**Is Claude Sonnet 5.5 a drop-in replacement for Claude Sonnet 5?**

*Hoping to change one string and ship.*

Not safely. At its September 28, 2026 launch, Claude Sonnet 5.5 (`claude-sonnet-5-5`) could break Claude Sonnet 5 code in five areas:

1. Turning off up-front thinking took `thinking: {"type": "between_tools"}` instead of `"disabled"`, at `high` effort or below.
2. Forced tool use (`tool_choice` types `any` and `tool`) returned a 400 error.
3. Thinking blocks were tied to the model and the conversation.
4. The `computer_20251124` computer use tool wasn't accepted on the Claude API and Claude Models on Google Cloud (Google managed).
5. The advisor tool rejected Claude Opus 4.8, Claude Opus 4.7, and Claude Sonnet 5 as advisors.

Search your request-building code for each of these before changing the ID.